**Letting users see themselves in a Win32 Zoom Video SDK app**

Showing the local user a preview of their own video takes two SDK calls in a Win32 app built on the Zoom Video SDK, and the app draws no frames because the SDK paints the target window handle itself. First the app asks its `IZoomVideoSDK*` (here `m_pZoomSDK`) for the video helper, then it hands the helper an HWND and compares the result with `ZoomVideoSDKErrors_Success`.

```cpp
IZoomVideoSDKVideoHelper* videoHelper = m_pZoomSDK->getVideoHelper();
ZoomVideoSDKErrors ret = videoHelper->startVideoCanvasPreview(hwnd);
return ret == ZoomVideoSDKErrors_Success;
```

The method doing the work is the Canvas API's `startVideoCanvasPreview`.